Dolores was laid off from a warehouse supervisor job after eleven years and has no room in her budget for a paid career service. She also wants whatever she builds during her search to stay with her as ordinary files.

Recruiter BFF, shortened to RBFF, fits both conditions according to its listing. It is a job search plugin for job seekers, listed in the Claude marketplace on claude.com at https://claude.com/marketplace/plugins/recruiter-bff. The listing describes it as "Free, in plain files you own." One example is its application tracker, which keeps job applications in a plain CSV file in the user's own folder. The listing page carries an "Add to Claude" link for adding the plugin.